# Claude Tag and GitHub: questions admins hear when something stops

**"Our recurring routine missed a run. Is it broken?"**
Not necessarily. A routine is a scheduled job in Claude Tag. When a recurring one can't reach its GitHub repository, it drops that single run and makes another attempt at its next scheduled time. It turns itself off once three runs in a row have failed over a period of an hour or longer.

**"Why was my one-time routine disabled after a single attempt?"**
A job scheduled to run once is disabled the first time it fails to reach its repository. Open the routine's page to read the cause.

**"Can we connect the GitHub Enterprise Server instance on our internal network?"**
Only if it can be reached from the public internet. Claude Tag can't connect to a host that sits on a private network and has no public address.

**"We followed the Claude Code GitHub Enterprise Server guide, and the host still isn't registered."**
Contact your account team. Adding a GitHub Enterprise host to a Claude organization isn't fully self-serve, and the guide may not take you to the end.

**"I asked for an Enterprise Server repository in a direct message and got a link."**
In a one-to-one direct message, that link means your GitHub Enterprise account isn't connected on claude.ai yet. Use the link to connect, then ask Claude a second time to add the repository.